**Q: Simplest code to let a tool call through unchanged after the user okays it? Claude Agent SDK, Python or TS.**

Hand the callback's input straight back in an allow result. The tool then executes exactly as Claude requested. In the Python `can_use_tool` permission callback:

```python
async def can_use_tool(tool_name, input_data, context):
    print(f"Claude wants to use {tool_name}")
    approved = await ask_user("Allow this action?")

    if approved:
        return PermissionResultAllow(updated_input=input_data)
    return PermissionResultDeny(message="User declined")
```

In the TypeScript `canUseTool` callback, whose first two arguments are `toolName` and `input`, the approving line is:

```typescript
return { behavior: "allow", updatedInput: input };
```

The `ask_user` helper is a placeholder for whatever prompt UI your application has. When the user declines, the deny branch blocks the tool and gives Claude the message.